An organization that wants to deliver MCP servers to its users of Claude Desktop on 3P (third-party mode) can push remote servers reached over HTTP/SSE and local servers started by a stdio command. It can also decide, tool name by tool name, between `allow`, `ask`, and `blocked` through a `toolPolicy`. The key that holds all of this is `managedMcpServers`, an array of objects labeled "Managed MCP servers" and supported from version 1.2581.0.